**Q: A colleague told me Spotify made Sonnet 4.5 its default model for large-scale code changes. Is that so?**

Yes, as of Anthropic's case study on Spotify's use of the Claude Agent SDK. Niklas Gustavsson, Chief Architect and VP of Engineering at Spotify, said: "Claude has consistently delivered the strongest performance for large-scale code transformation work, which is why it has become our model of choice over the past six months." He added: "As we raise the bar again, we've adopted Sonnet 4.5 as our new default, because it currently leads on the metrics that matter for fleet-wide engineering at scale." The assessment is Gustavsson's, and "currently" refers to the time he made the statement.